The Discord channels #security, #auth, #enterprise-wg, #hosting-wg and #client-implementors covered, in that order, Model Context Protocol (MCP) security, auth, internal enterprise use, the hosting of MCP servers and the implementation of MCP clients. All five topics, including the two whose channel names ended in "-wg", were given as examples of Interest Groups in SEP-1302. The channel names reflect the time of that proposal, which was created on 2025-08-05 and does not record later changes.